**Q: I keep hearing that Anthropic wrote up how its own staff use Claude Cowork. Which teams does it cover, and is there a common thread?**

Anthropic's guide "How teams at Anthropic use Claude Cowork" covers four internal teams and treats each as an archetype of knowledge work. Finance stands for data-heavy work, legal for document-heavy work, sales for relationship-heavy work and product for cross-functional work.

According to the guide, all four followed the same pattern: start with a specific pain point, build a plugin, then iterate. The guide offers a second reading too, in which each team climbed the same five levels of Claude Cowork adoption against different work. Anthropic presents the patterns and best practices as applicable to other organizations.